**My handler for the data retention error misses Claude Mythos**

*I catch the Claude API's 400 about needing data retention and show admins a hint to enable it. With a Claude Mythos model that branch never fires. Should I just map 404 to the same hint?*

Not directly. You're right that the status differs: for Claude Mythos models, the data-retention-required error arrives as a 404 `not_found_error` rather than a 400 `invalid_request_error`. However, a 404 has a second possible meaning, which is that you don't have access to the model.

Since either cause can be behind it, the first step is to ask your account team to confirm your access. Turn on retention only after that. A better hint for the 404 branch names both causes and puts the access check first.